A newly appointed administrator gets a jumble of questions about Claude in Slack: one on cost, one on a repository, one on something Claude recalled. She needs a way to sort them.

Administering Claude Tag comes down to six decisions, and each question touches one:

1. **Where it lives:** the paired workspace and its channels.
2. **Who steers it:** Owners hold the admin controls (on Enterprise, most can be shared through a custom role), and members shape their own channel.
3. **What it can touch:** repositories, credentials, connections and plugins, organized into access bundles scoped to different levels.
4. **How it behaves:** ambient or mention-only, plus written instructions.
5. **What it remembers:** channel and workspace memory that can be opened, edited and deleted.
6. **What it costs:** a monthly organization ceiling and a limit per channel.

She starts by working out which decision a question touches.